Claude for PowerPoint is installed for individual use from Microsoft AppSource, where the listing is named "Claude for Microsoft 365". The steps are:

1. Open the "Claude for Microsoft 365" listing on Microsoft AppSource.
2. Select "Get it now" to install.
3. Open PowerPoint, activate the add-in, and sign in with your Claude account.

The add-in is generally available to Pro, Max, Team, and Enterprise plans.